**Worked example: tracing arguments through Claude Code skills**

Arguments are the text that follows a skill's name. You can supply them when you type `/skill-name`, and Claude can supply them when it invokes a skill itself. Placeholders in the `SKILL.md` content mark where they land.

*Case 1: the whole input.* A `fix-issue` skill contains this line:

```text
Fix GitHub issue $ARGUMENTS following our coding standards.
```

Running `/fix-issue 123` replaces `$ARGUMENTS` with `123`, and Claude receives `Fix GitHub issue 123 following our coding standards...`

*Case 2: one argument at a time.* A `migrate-component` skill picks arguments by position, counting from zero:

```text
Migrate the $ARGUMENTS[0] component from $ARGUMENTS[1] to $ARGUMENTS[2].
```

With `/migrate-component SearchBar JavaScript TypeScript`, position 0 becomes `SearchBar`, position 1 becomes `JavaScript`, and position 2 becomes `TypeScript`. The shorthand `$0`, `$1` and `$2` does the same job.

*Case 3: nothing receives the input.* When you pass arguments and no placeholder takes one, Claude Code appends `ARGUMENTS: <your input>` to the end of the skill content. Three forms count as placeholders: `$ARGUMENTS`, an indexed form such as `$1`, and a named argument.

*Case 4: a position is empty.* An indexed placeholder such as `$1` stays as literal text, and it doesn't count as receiving an argument. A named placeholder such as `$issue` expands to an empty string, and it does count. So a skill whose only placeholder is `$1`, invoked with a single argument, keeps the literal `$1` and gets the `ARGUMENTS:` text appended.